Claude Sonnet 5.5 and Claude Haiku 5.5 have a one-way relationship for `thinking` blocks, the reasoning replayed from earlier turns. Claude Sonnet 5.5 reads blocks written by Claude Haiku 5.5 on every platform that offers both models. The reverse fails: Claude Haiku 5.5 cannot read Claude Sonnet 5.5's blocks. When a turn is routed that way, the request returns 200, the blocks are left out of that call, and the beta header makes the API report each of them:

```
{"type": "thinking_dropped", "reason": "model_binding_mismatch", "path": ...}
```